Amazon Bedrock and Claude Models on Google Cloud (Google managed) are partner-operated platforms, meaning that the partner rather than Anthropic decides when a model retires there. For that reason, the dates Anthropic announced on November 23, 2026 for Claude Opus 4.5 (`claude-opus-4-5-20251101`) did not extend to them. The model's lifecycle status and dates can differ on these two platforms, and each platform's model table is the place to check. Amazon Bedrock has separate tables for `bedrock-mantle` and `bedrock-runtime`.